A university library tool gathers vendor documentation about language models by matching titles. Its developer filters Anthropic's list on the wording used for newer Claude models, and the results skip the entries for Claude 3 and Claude 2.

The titles explain the gap. Most detailed Claude documents, such as the one for Claude 4, are titled "System Card". Two are titled "Model Card":

- The Claude 3 Model Card, at https://www.anthropic.com/claude-3-model-card, gives detailed documentation of Claude 3 models and includes the 3.5 addendum.
- The Claude 2 Model Card, at https://www.anthropic.com/claude-2-model-card, gives detailed documentation of Claude 2 models.

Both URLs end in `model-card`. Matching on both titles brings these two into the tool's results. The Model cards page of the Claude Platform documentation lists both kinds together.